**Claude Fable 5.2: two 400s that a capture cannot avoid**

Claude Fable 5.2 answers with a 400 when a request uses an advisor other than `claude-fable-5-2` or `claude-mythos-5-2`, and when it includes the `computer_20251124` tool anywhere off Amazon Bedrock. A captured request cannot be converted around either one. To measure preserved-thinking breaks (replayed `thinking` blocks invalidated by edits to earlier conversation content) in such traffic, replay it on the model it currently uses, as long as that model runs the check.